A nonprofit coordinator has spent years organizing her programs in Notion pages and databases. Hearing that Notion is investing in AI agents, she worries that the building blocks she relies on will be replaced.

Notion product manager Eric Liu addressed what would stay and what would grow in a Q&A with Anthropic about External Agents, the Notion feature built on Claude Managed Agents. Asked how Notion would change over the next six months, he said Notion would keep the same primitives around the page and the database. What it planned to build a lot more of was version control and humans in the loop. The reason, as Liu saw it, is that the interface is becoming more about people reviewing agents' work. His remarks were a statement of plans and not a list of shipped features.